# Network planning worksheet for a Docker Compose MCP tunnel host

Use this worksheet with the network team before installing a Claude Enterprise MCP tunnel stack on a Linux host or VM. It assumes Docker Compose; Kubernetes clusters use Helm instead.

| Question | What follows from the answer |
| --- | --- |
| Does the firewall allow DNS? | It has to. |
| Are outbound connections allowed on TCP 443 to the required hostnames? | They have to be. |
| Does the organization have an IP allowlist? | If so, an Owner adds the egress address of the deployment or of its forward proxy. |
| Does the network have a forward proxy? | If so, set it up before the install. |
| Can the deployment access `api.anthropic.com`? | If not, this affects the certificate choice. |

**Forward proxy exceptions.** Skip the proxy setup when it has already been done for this install. Skip it also when following "Add a host", the procedure that puts one more host beside a running Docker Compose install by copying the first host's files. Images built for a forward proxy are tied to a release: when the release you verify differs from the one they were built on, rebuild them on the verified one.

**Certificate consequence.** The stack's proxy, `mcp-proxy`, needs a server certificate from a certificate authority (CA) that the tunnel trusts. A deployment with no access to `api.anthropic.com`, or one that can't have a setup token, uses your own CA. You create that CA, and its key is in the deployment. If the key must stay outside, supply your own server certificate.

**Host sign-off.** Confirm Docker Compose 2.24 or later, cosign 3 or later, OpenSSL 3, a bash or zsh shell, and a user with Docker and `sudo` access.